**Reviewer rejected my CloudTrail filter for Anthropic's key checks**

*My pull request mutes any denied KMS event whose `associatedData` is `Y21lay12YWxpZGF0aW9u`. That string looks unique to Anthropic, so why did my reviewer call it unsafe?*

Your reviewer is right. Any caller can set that encryption context value, so a denial from someone other than Anthropic could carry it and be muted. The events you want to hide come from the checks that Anthropic runs on customer-managed encryption keys (CMEK) on Claude Platform and Claude Enterprise, four expected access-denied errors per check. Require all three of these to match:

```text
requestParameters.encryptionContext.associatedData = Y21lay12YWxpZGF0aW9u
userIdentity.accountId = 915198916910
resources.ARN = arn:aws:kms:<REGION>:<AWS_ACCOUNT_ID>:key/<KEY_ID>
```

Fill in the last line with your own key's region, AWS account ID and key ID.